The Helium 10 plugin for Claude lists several keyword tools on its Claude marketplace page. They include `analyze_keywords`, `get_keywords_by_asin`, `get_keywords_by_keyword`, `get_keywords_new_suggestion` and `get_keywords_rank_history`. These tools sit alongside the listing's statement that users can query keyword and ASIN data and extract insights from rank tracking directly in Claude. The plugin needs an active Helium 10 Diamond plan.